**A user cannot find the Claude Office add-in in the ribbon**

When someone reports that the Claude Office add-in is missing from their ribbon, the question to answer is whether that person or their group has been assigned the add-in. Assignment through nested groups is not supported, so membership in a group inside another group should not be relied on. According to the debug command in Anthropic's claude-for-msft-365-install plugin, the admin verifies the assignment by opening M365 Admin Center, going to Integrated apps, selecting the add-in and looking at its Users tab.